After moving its identity server to a non-standard port, a furniture retailer's assembly-help bot lost Claude API access. The host name was unchanged, so nobody had edited the Claude Platform settings.

Workload Identity Federation (WIF) compares two JWT claims exactly. The `iss` claim, which names the issuer, must equal the registered `issuer_url` byte for byte. Scheme, port and any trailing slash all count, and one differing character fails verification. If the bot's tokens now include the port in `iss`, the registered `issuer_url` needs it too.

The `aud` claim, which names the intended audience, must contain the federation rule's `audience` value as an exact match. When `aud` is an array, one of its elements has to match exactly.

Either mismatch yields only `401` `Authentication failed`, so the team decodes the JWT and compares both claims character by character.